**Q:** The Python revoke sample for Claude Platform OAuth linked billing (beta) reads `CLIENT_ASSERTION_FILE`. What goes in that file?

**A:** A client assertion, meaning a JWT for your app's **Expected audience**. It serves as your app's client authentication, which unlinking through `auth.claude.com` requires. The environment variable holds the file's path. Samples can also take the JWT pasted over the `YOUR_CLIENT_ASSERTION_JWT` placeholder.

```python
import os
from pathlib import Path

import httpx2  # comes with the Anthropic SDK

assertion_file = Path(os.environ["CLIENT_ASSERTION_FILE"])

response = httpx2.post(
    "https://auth.claude.com/v1/oauth/revoke",
    json={
        "connection_id": "ocon_01HV9Z",
        "client_id": "clid_01ABcDeFgHiJkLmNoPqRsTuV",
        "client_assertion_type": "urn:ietf:params:oauth:client-assertion-type:jwt-bearer",
        "client_assertion": assertion_file.read_text().strip(),
    },
    timeout=10,
)
```

Be aware that unlinking stops new requests that bill the customer until you exchange the code of a new approval.